# Briefing: Planning One of the High-Value Zoom Contact Center Use Cases

**Subject.** The Contact Center Integration guide in the Zoom plugin, a partner-built Claude plugin in anthropics/knowledge-work-plugins, and what it gives a team about to plan a build.

**Candidate projects.** The guide rates four use cases as high-value. Two are an agent notes app keyed by engagement and a CRM integration with Smart Embed events. The remaining two are campaign-driven routing to chat/video channels and a native app rejoin flow for dropped video sessions.

**Web and mobile techniques.** A team embedding Zoom Contact Center in a website is told to use campaign/web SDK scripts with readiness gating. A team writing a native mobile integration, such as one that might host the rejoin flow, is pointed to Android/iOS SDK service lifecycle patterns.

**Skills to bring.** The plugin's `contact-center` skill is primary. Alongside it the guide lists `zoom-oauth` for authorization patterns, `zoom-rest-api` for Contact Center API automation, and `zoom-apps-sdk` for Contact Center apps in the Zoom client.

**Shape of the build.** The guide's core architecture has five stages. The integration first initializes context and identity, and then starts the channel service. Third, it handles engagement events and context switches. Fourth, it persists workflow state scoped to the engagement. Its final job is to end and clean up the channel services.